**Porting guide: swapping `docker run` out of a Managed Agents spawn script**

A spawn script is the program that `ant beta:worker poll --on-work` calls to start a sandbox for one Claude Managed Agents (beta) session. Anthropic's example launches with Docker:

```bash
mkdir -p "/host/outputs/$ANTHROPIC_SESSION_ID"
exec docker run --rm \
  -e ANTHROPIC_SESSION_ID -e ANTHROPIC_WORK_ID \
  -e ANTHROPIC_ENVIRONMENT_ID -e ANTHROPIC_BASE_URL \
  -e ANTHROPIC_WORK_SECRET \
  -v "/host/outputs/$ANTHROPIC_SESSION_ID":/workspace \
  your-image
```

When you move to another launcher, carry these properties across.

1. **Forward five variables by name.** Pass the ones given to `-e` above and nothing more. Handing over the script's whole environment would include `ANTHROPIC_ENVIRONMENT_KEY`, which the poller sets alongside `ANTHROPIC_SESSION_ID`, `ANTHROPIC_WORK_ID` and `ANTHROPIC_ENVIRONMENT_ID`. The key stays on the host, and the worker in the sandbox authenticates with the work item's secret.
2. **Expect `ANTHROPIC_BASE_URL` to be optional.** The script sees it only if the poller's host has it set.
3. **Keep a way to collect output.** `/host/outputs` is a directory you choose. Mounted at `/workspace`, it holds the session's deliverables once the sandbox has exited. It collects the downloaded `skills/` tree and any intermediate files as well.
4. **Consider the API as an exit route.** Code in a sandbox can send data out through `api.anthropic.com`. To prevent that, run a proxy outside each sandbox that passes along only that session's API calls, and block all other routes to the API. The NVIDIA OpenShell sandbox example in `anthropics/claude-quickstarts` does this with a spawn script.